# Decision guide: awkward situations during `modernize-verify`

The command `/code-modernization:modernize-verify <system> [module]`, from the code-modernization plugin for Claude Code, rates each modernized module PROVEN, PARTLY PROVEN or NOT PROVEN after an independent re-check against the legacy behavior. Its instructions settle several cases in advance.

**The configuration points at a database or service that is neither local nor throwaway.** Claude is told to read that configuration before running any suite or the legacy code, and in this case to stop and ask which environment to use.

**A test fails because a tool is missing or the sandbox blocks it.** The failure stands, and the suite `note` gives the reason.

**The toolchain will not run.** The suite is recorded with `"executed": 0` plus a `note`, and the result is NOT PROVEN.

**A small edit would improve the verdict.** Claude may not hand-edit the built code, the tests, an output or a result for that purpose, and it writes nothing in `legacy/`.

**In a same-stack uplift, a test that pins old behavior fails on the new version.** The uplift check is this, with `$system` as the system's name:

```
python3 "${CLAUDE_PLUGIN_ROOT}/scripts/baseline_diff.py" analysis/$system/BASELINE.md --junit <results folder>
```

Such a failure is a difference, not a faulty test. A person chooses to fix the code, update the test, or add it to the "Approved differences" table (`| Test | Reason |`) in `BASELINE.md`. Approvals that belong to a person are never Claude's to give.

**An uplift removed a test file or changed more than a quarter of them.** That is a gap for a person to review; weakened assertions go undetected, since only file changes are visible.

**A Behavioral-silent delta in `DELTA_CATALOG.md` has no test naming its site's file.** The delta is listed, and the remedy is a characterization test at that site.